Kwame's agent processes supply orders for a restaurant chain. He discards the oldest picture of the screen every time a new one arrives, and his cache hits have all but vanished.

The cause is described in Anthropic's May 13, 2026 article "Best practices for computer and browser use with Claude." Kwame built the naive rolling buffer, a scheme that keeps only recent screenshots but drops old ones one at a time as they age out. Each drop changes the request prefix, so the prompt cache is invalidated continuously, on every turn. Anthropic notes that this is how rolling buffers earned their reputation for breaking caching. The fix is to prune in batches: the prefix then stays byte-identical for several turns, invalidates once when a batch is removed, and stays stable again afterward.